**I keep seeing "effort" next to the model settings in Claude Enterprise. What is it, and can I choose a starting value for people?**

Effort is how much work the model puts into a response, and higher effort costs more tokens. You can choose a starting value. In Claude Enterprise, a default effort level can be set alongside a default model, either for the whole organization or for a role. There is also a setting, currently in beta, that starts every new conversation on those defaults, meaning the default model and the default effort level. Because effort affects token use, weigh the level you pick against what the group's work needs.